An executive assistant books meetings with a colleague whom everyone in the office calls by a single initial, and she asks Claude to remember who that is. The memory-management skill in Anthropic's productivity plugin gives Claude three things to do for a person. It should create the profile file `memory/people/{name}.md`, or update the file if one exists. It should add the person to Key People in `CLAUDE.md`, the working-memory file checked first on every request, but only if they are important. It should also capture nicknames, which the skill calls "critical for decoding", since a request that uses only an initial cannot be understood otherwise. The skill's made-up sample profile for Todd Martinez records them near the top:

```markdown
# Todd Martinez

**Also known as:** Todd, T
**Role:** Finance Lead
```